**Q: My `except MCPError` block didn't fire when a tool returned data in the wrong shape. Is that a bug in the Python MCP SDK?**

That is expected behavior. In the Python MCP (Model Context Protocol) SDK, `call_tool` validates the result against the tool's declared output schema, and a mismatch raises an error other than `MCPError`. `MCPError` covers calls that don't go through, such as a server rejection or a closed connection.

The Python MCP client tutorial treats the two cases differently. An `MCPError` goes back to Claude as a failed tool result. A schema mismatch is not returned to Claude: it ends the query and the user sees the error. The tutorial's chat loop catches it with `except Exception as e:`, prints the message, drops the failed query from history and carries on with the session.